**Fastest start for a Bedrock proof of concept**

A single team that wants to try Claude Desktop on 3P against Amazon Bedrock, with no per-device prerequisite, can authenticate everyone with one shared key. That simplicity has two costs: a long-lived secret travels in the managed profile, and individual users cannot be told apart in CloudTrail. For a broad rollout, this method is not recommended. It is the bearer token approach, configured through `inferenceBedrockBearerToken`.